**On Kubernetes, can I deploy the older self-hosted Claude Managed Agents release with my current values files?**

Use the pre-upgrade files instead. The old server can't start with a setting that comes from a later release, so a rollback returns to the files it had before the upgrade. On Kubernetes:

1. Make a copy of the new release's values files. Repeating the upgrade overwrites them.
2. Place the old server values file, along with every old sandbox values file, in the top directory of the old release's archive.

The old files can give back access you removed later, so they need updating too, for example by replacing `auth.issuers` with its current value.